Claude Opus 4.8 and Claude Opus 4.7 share the same headline changes on migration to Claude Opus 5.6. Each token costs less on the new model. In Messages API requests, Claude Opus 5.6 always has thinking on, does not let the caller force a tool call, and uses a lower default effort than either older model. The accepted `tool_choice` types are `auto`, which is the default, and `none`. Other changes apply in addition to these.